**Choosing income and expense accounts from transaction tags**

On Tres Finance, the income or expense side of a crypto transaction is usually decided by its tag, regardless of which wallet is involved. A tag marking a product DEPOSIT sets `income_account` to a liability account. A product REDEMPTION tag sets `expense_account` to a liability account. Spending tags like MARKETING set `expense_account` to an expense account. Because no wallet condition is attached, each rule covers every wallet. The TRES Finance plugin's tres-erp-rule-suggestions skill calls this group of ERP rules the behavioral layer.